**Q: Newbie question! Claude Code told me I hit my "5-hour limit", but a friend's screenshot says "session limit". Are these two separate limits?**

They're one and the same window under two labels. Claude Code 2.1.312 (October 27, 2026) changed the wording of its usage limit messages: the 5-hour usage window, earlier called the "session limit", became the "5-hour limit". Your friend's screenshot shows the older wording.

The VS Code extension got a matching update in that release. It adopted the "5-hour limit" label too, and it began showing when a usage limit resets as a clock time, for example "Resets at 3:10 PM".